**A calculation that should wait for the database result**

An agent has two client tools, one that queries a product database and one that does arithmetic, and its developer wants to process a single call per round. Left at its defaults, the Claude Messages API might return both calls together as multiple `tool_use` blocks, which is parallel tool use. Sending `{"tool_choice": {"type": "auto", "disable_parallel_tool_use": true}}` limits every response to one tool call at most. The setting responsible is `disable_parallel_tool_use`, and its place is within `tool_choice`.